A freelance developer who builds a recipe-planning app is drafting next quarter's cost estimate. She chose her model while it carried a launch price, and she wants to know which numbers to put in her spreadsheet now.

The model is Claude Sonnet 5, and the Claude changelog settles her question. On August 10, 2026, Anthropic posted an entry titled "Claude Sonnet 5 introductory pricing is now the standard price." The rates stayed where they were: $2 per million input tokens and $10 per million output tokens. Input tokens are the units of text sent to the model, and output tokens are the units it writes back.

Her arithmetic uses those two rates directly. A month with 5 million input tokens and 1 million output tokens comes to $10 for input and $10 for output, or $20 in total at the announced standard price.